**Capacity proposal feedback: several sessions on one host**

The proposal packs multiple Claude Managed Agents sessions (beta, self-hosted sandboxes, Claude API) onto one machine with a common volume. Sharing a filesystem puts isolation between those sessions in our hands, so four points need answers first.

1. **Memory copies.** For a session with a memory store attached, the worker (the process serving it) keeps a working copy under `/mnt/memory/` and removes it when done with the session. If the worker exits without running teardown, the copy stays. Who sweeps leftovers, and what permissions on that path stop one session from reading another's files?

2. **Per-session credentials.** A claimed work item can carry a `secret` (`Secret` in C# and Go), which the worker uses instead of the environment service key. Memory store access depends on it, because those endpoints turn the environment key away. The common volume is the wrong place for it. It should enter only the sandbox serving its session, stay out of images, and never appear in logs.

3. **Mounts and users.** A tool call can do whatever its process is permitted to do, and custom tools or MCP servers served from the sandbox have the worker's permissions. Each sandbox should mount only the directories its tools need and run under a least-privilege user.

4. **Whose sessions are mixed?** If they come from different users running untrusted code, consider a separate workspace and environment per trust boundary. Each `ANTHROPIC_ENVIRONMENT_KEY` would then reach one boundary's sessions, whereas the key of a shared environment reaches all sessions in it.